A time-based loop in Claude Code uses the `/loop` or `/schedule` command. It is triggered by a specified time interval and stops when the user cancels it or the work completes, for example when the PR merges or the queue is empty. The Claude Code team considers it best for recurring work or for interfacing with external environments and systems. Usage is managed by setting longer intervals or by reacting to events rather than time.